The "agent is working" light in a warehouse inventory app sometimes never turns on, although an answer shows up later. The app uses Claude Managed Agents, and its TypeScript code, written with its own helper functions, looks like this:

```ts
// Wrong - events emitted before the stream opens never arrive on it
await sendMessage(sessionId, text);
const stream = await openStream(sessionId);
```

When a client sends a message first and opens the event stream second, anything emitted in between never arrives on that stream. Fast status transitions are among the casualties, which explains a light driven by `session.status_running` staying dark.

The missed events can still be read by listing the session's events with `GET /v1/sessions/{id}/events`. Swapping the two lines, so the stream is open before the message goes out, lets the app receive those early events live.